**Q: So Auto mode just stops working on February 16, 2027? We use Claude Desktop on 3P with Bedrock, and I'd like to know what to tell people.**

No, Auto mode itself doesn't end. What ends on February 16, 2027, at 10 AM Pacific Time (18:00 UTC), is Claude Code's built-in safety check, which reviews Claude's actions when the model provider doesn't.

After that, the outcome depends on the provider's review. Sessions that get it work as before. An action that needs a review and doesn't get one either waits for a user's approval or doesn't run.

Before the date, confirm that your provider reviews actions for each model that users can select. Also update Claude Desktop to 19.9903.1 or later on every device, because Auto mode turns can fail on earlier versions once the check ends.